An access token from the `gcloud` command, a project in `ANTHROPIC_GOOGLE_CLOUD_PROJECT` and a workspace ID in `ANTHROPIC_GOOGLE_CLOUD_WORKSPACE_ID` are what the following request uses to fetch file metadata. The two variables go into the URL, and the token goes into the `Authorization` header:

```bash
curl https://claude.googleapis.com/v1/projects/$ANTHROPIC_GOOGLE_CLOUD_PROJECT/locations/global/workspaces/$ANTHROPIC_GOOGLE_CLOUD_WORKSPACE_ID/invoke/v1/files \
    -H 'anthropic-version: 2026-10-21' \
    -H "Authorization: Bearer $(gcloud auth application-default print-access-token)"
```

That request is the Google Cloud (Anthropic managed) version of List Files, the beta Files API's `GET /v1/files` endpoint.